An incident lead disagrees with an automated verdict that marked an unusual API call as expected behavior. He wants to know what the AI actually looked at before deciding, so he can tell whether the call was sound.

In CLUE (Claude Looks Up Evidence), the detection and response platform Anthropic built for its own security team, every investigation leaves a transcript. According to Anthropic, each investigation can be audited for exactly what Claude examined and how it reached its conclusions. This matters because Anthropic's Detection Platform Engineering team found CLUE's accuracy harder to quantify than its speed. While the team was still building feedback loops to measure how often Claude or the analysts missed something, it said the transcripts help, since a reviewer can trace the path behind any verdict.